An admin of a Claude Enterprise organization who wants to know how a particular skill or plugin fared in skill and plugin scanning, the automatic check for malicious content, can look it up item by item. The place to go is Organization settings > Plugins & skills. Two tabs on that page display each item's scan result: "Inventory" and "Requests."